**Switching, removing or setting up a plugin from a Claude Code session**

A message ending in `installed in this project` appears in an interactive Claude Code terminal session when you try to disable, uninstall or configure a plugin that is neither built in nor on the **Installed** tab. For a plugin that is there, turning it on or off happens on the **Installed** or **Built-in** tab through `/plugin enable` and `/plugin disable`. Removal happens on **Installed** through `/plugin uninstall`. Its `userConfig` dialog opens with `/plugin configure`, which tells you if no `userConfig` is declared.

```text
/plugin config <plugin>
```

Here `config` is the alias for `configure`.